Update External Storage on Claude Platform on AWS uses a regional host, `aws-external-anthropic.$AWS_REGION.api.aws`, and is signed with curl's `--aws-sigv4` and `--user` options. The beta request also carries a session token header, a workspace ID header, and the version and beta headers. This call renames an External Storage bucket to "x":

```bash
curl https://aws-external-anthropic.$AWS_REGION.api.aws/v1/organizations/external_storage/$EXTERNAL_STORAGE_ID \
    -H 'Content-Type: application/json' \
    -H 'anthropic-version: 2026-10-21' \
    -H 'anthropic-beta: efs-2026-10-01' \
    --aws-sigv4 "aws:amz:$AWS_REGION:aws-external-anthropic" \
    --user "$AWS_ACCESS_KEY_ID:$AWS_SECRET_ACCESS_KEY" \
    -H "x-amz-security-token: $AWS_SESSION_TOKEN" \
    -H "anthropic-workspace-id: $ANTHROPIC_AWS_WORKSPACE_ID" \
    -d '{
          "display_name": "x"
        }'
```